Getting less thinking out of Claude Opus 5.5 is done through effort, because the Claude API refuses both an off switch and a token budget for this model. Sending `thinking: {type: "disabled"}` or `thinking: {type: "enabled", budget_tokens: N}` produces a 400 regardless of effort. Remove the `thinking` field and set a lower `output_config.effort`. A related rule covers Mythos 5, 5.1 and 5.2 and Fable 5, 5.1 and 5.2: when they return a 400 for `{type: "disabled"}`, the remedy is a request with no `thinking` parameter at all.